Inspecting the opening context of an air-cargo analytics agent on `claude-opus-5-5`, an engineer finds only a line or two for each packaged capability and files a bug: the detailed instructions seem to be missing.

Nothing is broken. With Agent Skills, directories whose main instructions live in `SKILL.md`, the context window is ordered from top to bottom like this:

1. The agent's core system prompt.
2. Short snippets from each Skill appended to it, such as bigquery, docx, nda-review, pdf, pptx and xlsx.
3. The conversation, in order.

Full instructions enter during the third part. When `claude-opus-5-5` decides a Skill is relevant, it makes a Bash call such as `cat /mnt/skills/pdf/SKILL.md`, and the file's contents come back as the stdout of the tool result. To see them, the engineer should read further down the transcript.